**The Files API and Foundry hosting options**

The Files API is generally available on the first-party Claude API, Claude Platform on AWS and Microsoft Foundry, and it is not supported on Amazon Bedrock or Google Cloud Vertex AI. Foundry has two hosting options, and only Hosted on Anthropic deployments accept it, while Hosted on Azure deployments return a 400. Three other features carry identical rules: the code execution server tool, Agent Skills in the Messages API, and programmatic tool calling.